Bootstrapping is the first step of building a threat model with Claude in Anthropic's May 27, 2026 Claude Opus guide, "Using LLMs to secure source code". The team feeds the model what a new security engineer would get on day one: architecture docs, wikis, entry points, git history and past vulnerabilities. It then asks for a threat model covering system context, assets, entry points and trust boundaries. Finally, the model clusters past bugs and lists the relevant vulnerability classes. The result should document which vulnerabilities the team does and doesn't care about, and why.